Five colleagues are building a warehouse inventory assistant and want to know which level of Claude API access their new Console organization will begin at. They have a Claude Team plan with three Standard seats and two Premium seats.

Linking the plan to claim its included API credits sets a minimum usage tier. Any Claude Console organization linked to an eligible Max, Ultra, or Team plan moves up to at least the Start tier. When the monthly included credits are over $200 USD, it moves up to at least the Build tier.

This team's pool is $260 USD a month: three seats at $20 plus two at $100. That is over the threshold, so the minimum is Build. A Max plan ($100) has Start as its minimum, and so does Ultra, because exactly $200 is not over $200.